An 86% cut in the cost of validating and enriching sales leads, with accuracy climbing from 18% to 97%, is one of the results Anthropic cited in "Building an AI-native revenue organization" on September 15, 2026. The company behind those numbers also reported a 7x return during the first year of its AI investment. That company was Cox Communications.